# Plan review: a draft Claude Cowork rollout on Claude Enterprise

An admin submitted this draft for deploying Claude Cowork, Claude's product for delegated multi-step work:

> 1. Enable connectors for Slack and Google Workspace.
> 2. Set up and enforce SSO.
> 3. Configure RBAC, assuming every custom role asks for approval on connector calls.
> 4. Launch, and add plugins later.
> 5. Pull Cowork transcripts from the audit logs.

**Steps 1 to 3 are out of order.** Single sign-on (SSO) is set up before role-based access controls (RBAC), and connectors, the links between Claude Cowork and work tools, come after RBAC so that access controls exist before they go live. Setting up SSO is also distinct from enforcing it. Hold both enforcement and any migration to custom roles until SSO and RBAC are fully configured.

**Step 3 assumes the wrong default.** Only a role created now starts at "Needs approval", where members confirm each call. Roles that were already in place were set to "Always allow" on every connector, and nothing changes until the role is narrowed. Open each role's Connectors tab. Users on a built-in role are a further case: they see every connector enabled org-wide, subject to the organization's tool policies for each connector.

**Step 4 postpones pre-launch work.** Plugins are the way an organization curates the Claude Cowork experience. Seed the private plugin marketplace if applicable, and configure distribution policies and pre-approve plugins before launch. Users then start with high-value workflows instead of starting from scratch.

**Step 5 won't work.** Claude Cowork activity isn't among the events that audit logs record. Use the Compliance API for session transcripts.